**Testing how an MCP server reacts to a client's declared extensions**

An MCP server is allowed to register different things depending on the extensions its client declares, so a tool can vanish when a declaration is withdrawn. You can watch this in the MCP Inspector web client by reconnecting to the `test-servers/configs/advertised-extensions-http.json` fixture with the Tasks extension unchecked, after which one tool is gone. The checkboxes that shape the Inspector's `capabilities.extensions` for this kind of debugging are under **Advertised Extensions** in Server Settings.